The ad operations lead at a sports media company has three jobs before Friday: find out why a deal isn't working as planned, pause a second deal during a sponsorship, and prepare a newly launched site to carry ads. His company sells its ad space through a PubMatic Publisher account.

All three fall within what the PubMatic MCP connector for Claude offers to Publisher accounts. Reporting and insights covers publisher performance and deal troubleshooting. Deal and PMP operations lets him create, update, pause, and resume deals, so the second deal can be paused and resumed later. Inventory setup lets him create sites and ad tags for the launch. After connecting his PubMatic account, he makes these requests in Claude through conversational prompts. The connector shows only the tools his authenticated account is entitled to.